`[verify against current AI Act text]` is a tag attached to the recorded reasons for an AI system's EU AI Act role and risk tier, stored as `role_basis` and `tier_basis` beside `role` and `tier`. It is there because article mapping is complex and the AI Act has not finished phasing in, so checking falls to the lawyer. The process that writes these values opens with the question "Who does what to this system?" and limits `role_basis` to a single sentence. That process is the classification walk-through of ai-inventory, a skill in Anthropic's ai-governance-legal plugin in the claude-for-legal repository.